**Claude skips thinking on questions that deserve it**

With adaptive thinking, Claude determines whether and how much to think, and a developer may find that it thinks too rarely or too briefly for a task. Rewriting the prompt is the second step of the remedy, not the first. The order in the Claude API is to raise a request setting and then steer thinking from the prompt. The setting to raise is effort, at `output_config.effort`.